**One link to findings that keep changing**

New interviews make an existing findings doc out of date. To give the product team a single link that can be refreshed, by re-running the skill that synthesizes the transcripts or by putting that skill on a schedule, ask Claude in Cowork to publish the themes as an artifact. The request can include a change note at the top:

```
Publish those themes as an artifact for the product team. Keep a "what shifted since last round" note at the top.
```